**Standard input as a request source for `ant`**

Standard input (stdin) is the second way to give a request to `ant`, Anthropic's command-line tool for the Claude API, alongside flags. It carries a complete body in either JSON or YAML. Three shell forms deliver it dependably: a heredoc (an inline block of text), a `< file` redirect, and a here-string written `<<<"$body"`, which bash and zsh support. All three have the data in place when `ant` starts.

```sh
ant beta:agents create < agent.yaml
ant beta:agents create <<<"$body"
```

Agents are a beta resource, hence the `beta:` prefix. Output from a still-running command is not dependable input.